**Reference card: Anthropic's example ticket classifier for the Claude API**

**Suitable model.** Claude Haiku 5.5, identified as `claude-haiku-5-5`. No current Claude model is faster or more cost-effective. Run it at `low` effort, a level at which it handles simple requests sent in high volume, including classification. The Python SDK argument is `output_config={"effort": "low"}`.

**Where the ticket goes.** The text of the ticket is a template variable wrapped in `<request>` tags. Its name depends on the SDK language:

| Language | Variable |
|---|---|
| Python | `ticket_contents` |
| TypeScript, C#, Go, Java | `ticketContents` |
| PHP | `$ticketContents` |

In Python it is the parameter of `classify_support_request`, and an f-string inserts it as `<request>{ticket_contents}</request>`.

**Valid labels.** An intent is the category that Claude assigns. The prompt names three and allows no others: `Support, Feedback, Complaint` (a single label), `Order Tracking`, and `Refund/Exchange`. Each sits in an `<intent>` tag of its own, and an `<intents>` block encloses all three.

**Examples inside the prompt.** The prompt is few-shot, meaning that it shows sample tickets with their correct outputs to improve accuracy and consistency. One worked example demonstrates the format. Additional examples, numbered from 2 up to 9, come after an `<examples>` tag and follow this shape, with the ticket text shortened here:

```text
<example 9>
Example 9 Input:
<request>Your website keeps sending ad-popups that block the entire screen. ...</request>

Example 9 Output:
<summary>The user requests help accessing their web account information.</summary>
<intent>Support, Feedback, Complaint</intent>
</example 9>
```